**Q: Could I grab one work secret at startup and share it across all my self-hosted Managed Agents containers? It would simplify our config a lot.**

Don't. `ANTHROPIC_WORK_SECRET` is a per-session credential. Its value is `work.secret`, taken from the individual work item that your poller claimed, and it must be passed only into the sandbox serving that session.

The worker inside the container authenticates with it, and it also uses the secret for the session's memory stores. If the secret isn't passed through, sessions with memory stores fail at claim time. So set the variable at container launch, from the item that triggered the launch.

Never log the secret. Check any debug output that dumps whole work items or container environments, since both contain it.